Priya runs a two-lawyer practice and has no opinion on how quickly other people's reference material goes stale. She wants to know what she gets by accepting the standard settings. The Legal Builder Hub plugin's cold-start-interview skill has default thresholds for freshness reminders, which prompt a user to verify that material bundled in a community skill is still current. Each default comes with a reason.

Regulatory content gets 6 months, because regulators update frequently and enforcement priorities shift. Procedural content gets 12 months, since court rules and procedures change more slowly. Stylistic content, meaning house style and formatting templates, gets 24 months. The shortest limit, 3 months, goes to unknown content, because a skill that doesn't declare freshness is treated cautiously. If Priya says "use defaults," the skill tells Claude to record these four values in her practice profile.